**The two-question test in Claude Code**

The two-question test is a filter to apply before writing any information down for Claude in Claude Code. It asks:

1. Could Claude find this by reading the code?
2. Would Claude actually go and look?

When the answer to both is yes, the information should be left out. A project's test framework usually earns two yes answers, since Claude reads the repository at the start of each task. A decision made in a team meeting fails the first question, because it never reached the repository.